An optional parameter, for structured outputs on Claude 5.5 and earlier models (Claude Mythos Preview included), is any parameter that its schema doesn't list in `required`. A request may contain no more than 24 of them. The count is one total that adds together every strict tool schema (tools with `strict: true`) and every JSON output schema in the request. Because of that summing, simple schemas can use up the allowance between them: four strict tools with six optional parameters apiece reach 24 exactly, even though each tool looks modest when read alone.